# Decision guide: plain aggregator or MCP subregistry?

A team that builds on Model Context Protocol (MCP) Registry data is building an aggregator: a downstream consumer that provides additional value, such as a marketplace with user ratings and security scanning. The open question is whether it should also be a subregistry. On either path, plan for change, because the MCP Registry is in preview and breaking changes or data resets may occur before general availability.

**Do clients need a standardized interface to your data?** If MCP host applications or other clients should read server metadata from your service in a standard way, implement the OpenAPI spec that the MCP Registry defines. Implementing that spec is what turns an aggregator into a subregistry. A service that consumes registry data without implementing the spec is still an aggregator.

**Should your own data travel with each server record?** The subregistry OpenAPI spec lets a subregistry inject custom metadata through the `_meta` field of a server's `server.json`. User ratings, download counts and security scan results all fit there. This excerpt shows them attached to an email server:

```json
{
  "name": "io.github.username/email-integration-mcp",
  "version": "1.0.0",
  "_meta": {
    "com.example.subregistry/custom": {
      "user_rating": 4.5,
      "download_count": 12345,
      "security_scan": {
        "last_scanned": "2025-10-23T12:00:00Z",
        "vulnerabilities_found": 0
      }
    }
  }
}
```

**Which key should hold the custom fields?** The recommendation is a key that reflects the subregistry itself, as `"com.example.subregistry/custom"` does above.